**Replacing a hand-written dispatch loop**

Ravi's internal IT bot lets Claude look up ticket status. He wrote a `switch` statement that inspects each reply, checks the arguments by hand, calls the matching function and sends another request. Every new capability adds more of this plumbing.

The Anthropic TypeScript SDK offers tool helpers for this job. They are helper functions that create runnable tools, which the beta `anthropic.beta.messages.toolRunner()` method invokes automatically. The helpers support validation with JSON Schema, Zod or Standard Schema, so Ravi can pick the format his team already uses. With Zod, his tool becomes:

```ts
import { betaZodTool } from '@anthropic-ai/sdk/helpers/beta/zod';
import { z } from 'zod/v4';

const ticketTool = betaZodTool({
  name: 'get_ticket',
  inputSchema: z.object({ id: z.string() }),
  description: 'Get the status of a ticket',
  run: (input) => `Ticket ${input.id} is open`,
});
```

He lists `ticketTool` in the `tools` array passed to `toolRunner()`.